**Annotated command: one team's batch traffic, line by line**

The cURL request below stacks five filters on `/v1/organizations/usage_report/messages`, the usage endpoint of the legacy Usage and Cost API. It works for Claude Console organizations with Admin API credentials. For new integrations, the Usage and Cost Analytics API (beta) is the one to choose.

```bash
curl "https://api.anthropic.com/v1/organizations/usage_report/messages?\
starting_at=2025-01-01T00:00:00Z&\
ending_at=2025-01-08T00:00:00Z&\
workspace_ids[]=wrkspc_01JwQvzr7rXLA5AGx3HKfFUJ&\
api_key_ids[]=apikey_01Rj2N8SVvo6BePZj99NhmiT&\
api_key_ids[]=apikey_01ABC123DEF456GHI789JKL&\
models[]=claude-opus-5-6&\
service_tiers[]=batch&\
context_window[]=0-200k&\
bucket_width=1d" \
  -H "anthropic-version: 2026-10-21" \
  -H "x-api-key: $ANTHROPIC_ADMIN_KEY" \
  -H "User-Agent: YourApp/1.0.0 (https://yourapp.com)"
```

- **`workspace_ids[]`** selects a workspace by ID. Look the ID up in the Claude Console or call List Workspaces. A second workspace takes a second line, such as `workspace_ids[]=wrkspc_01XYZ789ABC123DEF456MNO`.
- **`api_key_ids[]`** appears twice because two keys are wanted, and each ID travels in a parameter of its own. The List API Keys endpoint supplies these `apikey_` IDs.
- **`models[]`** keeps usage of `claude-opus-5-6`.
- **`service_tiers[]`** keeps the `batch` tier.
- **`context_window[]`** keeps the `0-200k` range. Its name is singular even though the model and service tier filters above it are plural.
- **`x-api-key`** authenticates the report request. It is separate from the key IDs being filtered on, and a key scoped to a single workspace does not work here.
- **`User-Agent`** identifies the integration, which helps Anthropic understand usage patterns. Swap in your own app name, version and URL.